The day before a company town hall, an internal communications manager runs a rehearsal of the Zoom webinar to test a new live-transcript app, and the app receives nothing. She had also hoped it would collect audience questions and poll results.

The RTMS troubleshooting guide in the partner-built Zoom plugin, in Anthropic's knowledge-work-plugins repository, addresses both points. Webinar practice sessions are not documented for Zoom RTMS support. RTMS events, which tell an app that media streaming has started, are expected when the webinar goes live to attendees, not during practice sessions. Silence in her rehearsal is therefore consistent with the documented behavior, and a meaningful test needs a webinar that has gone live. As for her second hope, the guide says that webinar Q&A and Polls data are not exposed via RTMS, so the app cannot get them that way.